A developer at a property management company has an agent that fetches records, trims them and hands them to another service. Every intermediate result passes through the model, and he wants those steps chained without that detour.

Anthropic's April 2026 agent harness article recommends giving Claude a code execution tool, such as a bash tool or a language-specific REPL. Claude can then write code that expresses tool calls and the logic between them. It decides which results to pass through, filter or pipe into the next call without touching the context window. Only the output of the code execution reaches that window.

In Anthropic's account, this moves the orchestration decision from the harness (the scaffolding around the model) to the model itself. The article adds that code is a general way for Claude to orchestrate actions, so a strong coding model is also a strong general agent.